Months of chat history accumulate in a tabletop campaign companion, and the whole log goes to Claude with each request. One evening the session recap stops short. The developer's truncation check looks only for the output limit being hit, so the partial recap is saved as final.

The Claude Messages API has a separate value for this case. `stop_reason: "model_context_window_exceeded"` means that the response filled the model's context window, whereas `max_tokens` means that it reached the limit set in the request. Treat the response as truncated. The Python check should cover both:

```python
if response.stop_reason == "model_context_window_exceeded":
    print("Recap incomplete: the context window is full")
elif response.stop_reason == "max_tokens":
    print("Recap incomplete: token limit reached")
```

The app can then label the recap as partial. Requests that enable Resumable Messages, a beta feature, follow its steps for both of these stop reasons instead.